When the content before a thinking block has been modified, a Claude model with preserved thinking sees that block fail the prefix check. A developer can decide what follows. One option rejects the request with a 400 error. The other has the Claude API discard the failing blocks instead of returning that error, though losing thinking this way comes at a cost that should be weighed. The choice between the error and the drop is made with `prefix_mismatch_behavior`.